# How to Prepare a HiDPI Image for Zoom's `drawImage()`

In the Zoom Apps SDK Layers API, `drawImage()` places static images on the rendering canvas, but it does not directly support HiDPI image sizes. The Layers API reference in the partner-built Zoom plugin (in Anthropic's knowledge-work-plugins repository) gives a procedure for HiDPI and Retina displays.

1. Read the scaling ratio from `window.devicePixelRatio`, falling back to 1, and draw to the canvas using it.
2. Divide the ratio out of the x and y coordinates that go to `drawImage`.
3. Keep the ratio for the width and height.
4. For a full-screen image, be ready to tile the screen, since tiling may be needed.

In code, the canvas dimensions are multiplied by the ratio, and `ctx.scale(dpr, dpr)` lets the drawing code keep working in logical pixels:

```javascript
const dpr = window.devicePixelRatio || 1;
const canvas = document.createElement('canvas');
canvas.width = 1280 * dpr;
canvas.height = 720 * dpr;
const ctx = canvas.getContext('2d');
ctx.scale(dpr, dpr);
// ... draw at logical pixels ...
const imageData = ctx.getImageData(0, 0, canvas.width, canvas.height);

await zoomSdk.drawImage({
  imageData,
  x: 0, y: 0,
  zIndex: 0
});
```

Pass the object that `getImageData()` returns. The `imageData` option expects a standard JavaScript `ImageData` value holding width, height and pixel bytes, and a base64 data URL does not qualify.

Placement depends on the rendering mode. Immersive mode, which covers the entire meeting view, treats coordinates as CSS pixels relative to the meeting canvas, and it scales them automatically for different window sizes.